When the previous marketing manager left, Hana inherited a regional dental group's Bing ad account with no handover notes. She wants a full review from top to bottom and isn't sure where to start.

The `microsoft-ads-audit` skill, part of the Microsoft Ads Skills by PaidSync.ai plugin in the Claude marketplace, audits a Microsoft Advertising (Bing Ads) account end to end, and it follows a set order. Conversion tracking comes first. After that, the audit covers campaign structure, bid strategy measured against conversion volume, budgets and lost impression share. For Hana, the starting question is settled by the skill itself: tracking is examined before structure, bids or budgets. She can have the audit work from the account's Microsoft Advertising reports, or live through the PaidSync connector bundled with the plugin.